Relationship Signals is a part of the prep document built by the `/pre-meeting` skill in Anthropic's Claude for Financial Advisors plugin. Claude is told to fill it first from the meeting-intelligence tool's AI results, summaries and insights (when the connector exposes them), and then from CRM freeform notes fields, such as meeting notes or "notes"/"comments" on the contact or household record. CRM structured task or action-item fields are never used. In the skill's reasoning, those fields track what's due, not what's true about the relationship, and RIAs (registered investment advisers) use them inconsistently.